Handing every tool from an MCP session to Claude takes one list comprehension in Python, given an initialized Model Context Protocol (MCP) session `mcp_client` and an `AsyncAnthropic()` client:

```python
tools_result = await mcp_client.list_tools()
runner = client.beta.messages.tool_runner(
    model="claude-opus-5-6",
    max_tokens=1024,
    messages=[{"role": "user", "content": "What tools do you have available?"}],
    tools=[async_mcp_tool(tool, mcp_client) for tool in tools_result.tools],
)
```

Prompt messages go through `mcp_message(message)`, and resources through `mcp_resource_to_content(resource)` for a content block or `mcp_resource_to_file(resource)` for an upload. All four are client-side MCP helpers imported from `anthropic.lib.tools.mcp`, available on Python 3.10 or later once you run `pip install "anthropic[mcp]"`.